On-demand compaction, which returns a conversation summary when requested (Claude Platform beta, header `compact-2026-09-04`), supports fourteen models in addition to its 4.x ones:

- Opus: `claude-opus-5`, `claude-opus-5-5`, `claude-opus-5-6`
- Sonnet: `claude-sonnet-5`, `claude-sonnet-5-5`, `claude-sonnet-5-6`
- Haiku: `claude-haiku-5-5`
- Fable: `claude-fable-5`, `claude-fable-5-1`, `claude-fable-5-2`
- Mythos: `claude-mythos-5`, `claude-mythos-5-1`, `claude-mythos-5-2`, `claude-mythos-preview`

Each of these accepts a request with `"compaction": {"type": "summarize"}`.